A university librarian, Chen, maintains a guide to teaching resources, and each entry records the rights holders, the year, and the license. A faculty member has asked him to add Anthropic's course on AI for teachers, and he doesn't want to guess at the terms or assume that Anthropic is the only owner.

The course is "AI Fluency for educators" on Claude Academy. Its copyright is dated 2025 and held by three parties: Rick Dakan, Joseph Feller, and Anthropic. It is released under the CC BY-NC-SA 4.0 license. Chen's entry can therefore read: "AI Fluency for educators. Copyright 2025 Rick Dakan, Joseph Feller, and Anthropic. Released under CC BY-NC-SA 4.0." When colleagues ask what terms govern the course, CC BY-NC-SA 4.0 is the license he points them to.